**Q: I'm new to managing Claude Desktop for my team. Can I centrally define rules for Auto mode, and what does that setting look like?**

You can, from Claude Desktop v6.28899.2 (2026-11-19) on. That release added `autoModeRules`, a managed configuration key of type object that holds Auto mode rules. `autoModeRules` is the MDM key name, and in JSON (used for non-MDM users or Bootstrap, for example) it sits at `workspace.autoModeRules`:

```json
{
  "workspace": {
    "autoModeRules": {
      "allow": ["<string>"],
      "soft_deny": ["<string>"],
      "hard_deny": ["<string>"],
      "environment": ["<string>"],
      "classifyAllShell": "<boolean>"
    }
  }
}
```

Four fields are arrays of strings: `allow`, `soft_deny`, `hard_deny` and `environment`. The fifth, `classifyAllShell`, is a boolean. Before the key went into a device profile, the release notes asked for every device to be updated first.